Two threads in a video-captioning back end can renew the same studio's tokens: the scheduler and an admin's "renew now" button. Both might read the same stored refresh token and send it. The studios are billed through Linked billing, part of the Claude Platform OAuth beta, where a refresh replaces the token sent, and a replaced token arriving after 30 seconds ends the customer's connection.

Anthropic's Python refresh sample serializes the work per connection ID. It takes the lock before loading the stored tokens and keeps it until the new ones are saved:

```python
import threading
from collections import defaultdict

connection_locks: defaultdict[str, threading.Lock] = defaultdict(threading.Lock)

with connection_locks[connection_id]:
    tokens = load_tokens(connection_id)  # your secret store read
    # refresh, then save the new tokens before leaving this block
```

That covers the scheduler and the button only while they share one process. A `threading.Lock` doesn't reach other replicas, so a deployment with several needs a lock that all of them share, which you supply.